An office manager at an architecture studio notices that the equipment checkout log is useless. Staff borrow cameras and laser measures by asking Claude, which calls the studio's MCP server, yet the log can't show who took what. The server is protected with an API key, and the studio uses the Claude app on a Team plan.

The cause is how the key is shared. On Team and Enterprise plans, an Owner enters one API key for an MCP server in the Claude app, and all members share it. Every request carries the same secret, so the server can't tell one person from another and must not rely on the key for identity.

To record each borrower, the studio's developer should switch to OAuth, where each person signs in with their own account and the access token identifies them.